Three timestamps sit in every agent token that reaches an esports tournament-bracket service, and the verifier so far looks only at the expiry. The developer wants to know what to do with the other two.

The tokens are workload authorization grants from Claude Managed Agents (beta, by request), short-lived JWTs that identify an agent and its organization.

```json
{
  "iat": 1796745600,
  "nbf": 1796745585,
  "exp": 1796745645
}
```

The required time check uses two of them: the current time must fall between `nbf` (not before) and `exp` (expiry). Looking at `exp` alone is incomplete. The third, `iat`, is the signing time. If the authorization server also checks `iat`, it should allow a few seconds of clock skew. A grant expires at most 45 seconds after it is issued.